"It's slow somewhere, but I can't tell you where," a backend engineer tells his lead about their furniture-assembly helper. Customers describe the step they are stuck on, the app sends requests to the Claude API, and the answer shows up late. He has been guessing at the cause by reading the code.

He can replace the guessing with measurement. In Claude Code, the Claude API skill's `/claude-api` command has a `latency-optimize` subcommand:

```
/claude-api latency-optimize
```

It measures where the application waits for the Claude API. Latency, the time a model takes to process a prompt and generate output, can be influenced by model size, prompt complexity and the underlying infrastructure, so a slow-feeling app has several possible causes. After locating the wait, the same command tests changes that shorten it without lowering output quality.